**Is my account ID logged when the built-in browser checks a site?**

*Our Claude Desktop on third-party (3P) setup is configured through MDM. Does Anthropic's site safety check log say who I am?*

The account ID field is empty in your case. The built-in browser checks public website addresses against Anthropic's site safety list, and Anthropic retains basic logs of those checks. For the built-in browser, the account ID in the logs is filled in only when the organization uses the Enterprise Admin Console. The reason is that a console-managed app is the only kind that sends the check as a signed-in user. This rule concerns the account ID field. The basic logs also list the IP address, request timestamp, and OS/Chrome version.